**Which credential authorizes adding an encryption key?**

To create, validate, and attach a customer-managed encryption key (CMEK) on Claude Platform, a developer authenticates to the Admin API with an access token. That token needs one particular scope, `org:admin`. Obtain it before starting, because the create, validate, and attach calls all depend on it. A leftover `ANTHROPIC_API_KEY` would be sent in its place by the SDK or the `ant` CLI, so unset that variable and supply the token through `ANTHROPIC_AUTH_TOKEN`.